**A rejected advisor after upgrading to Claude Sonnet 5.6**

If Claude Sonnet 5.6 turns down the advisor that your Messages API code has been using, replace it with a different one. Plan, too, for encryption of the advice itself. Five migration paths carry this advisor item: those that begin at Claude Haiku 4.5, at Claude Haiku 5.5, or at Claude Sonnet 4.6, 5, or 5.5.